**Does MessageAccumulator parse structured output too?**

*A seasoned developer asks:* The accumulator in the Anthropic PHP SDK parses tool input from a Claude stream, so I expect it also fills in structured output and `parsedOutput()` hands me my object. Safe assumption?

*Expert's reply:* That assumption fails. `MessageAccumulator`, which builds a complete message from stream events, gives you parsed tool input, the stop reason and usage, but structured output is not parsed for you. Calling `parsedOutput()` on an accumulated message returns `null`. If you use a `StructuredOutputModel` class, for example one named `Person`, construct the object yourself from the message's text block, here called `$block`:

```php
$person = Person::fromArray(json_decode($block->text, true));
```